**Single-request timing: where it fits and where it stops**

Single-request timing uses a probe, a tool that times one request shape on the Claude API. For three kinds of change it is the cheapest route able to see a latency effect: prompt caching, a shorter prompt and a per-call setting. Its limit is that a timing carries no information about the quality of the answers. A change that looks faster under the probe therefore still has to meet the eval, the project's quality test, before anyone calls it a win.